**Q: My PostToolUse hook rewrites the plan and the user's answers before Claude sees them. In Cowork cloud sessions it seems to do nothing now. Why?**

Cowork cloud sessions stopped permitting those two replacements in Claude Code 2.1.321 (November 9, 2026). A PostToolUse hook there can no longer replace the answer to AskUserQuestion, and it can no longer replace the plan in ExitPlanMode's result. Claude reads the originals in both cases: the answer as it was given and the plan as the tool returned it. A hook written to substitute either of these has no such effect in a Cowork cloud session from that version on.